**Q: Does process-letter's final round letter just repeat the IOI requests with a later deadline? That's what I assumed.**

A: It does more than that. In the process-letter skill from Anthropic's Investment Banking plugin (anthropics/financial-services), the final bid or second round letter adds requirements beyond the indication of interest (IOI), the buyer's first-round submission. The letter provides the draft purchase agreement (SPA/APA) and requests a markup. It requires committed financing letters, whereas the IOI asks about financing sources and certainty. It specifies what confirmatory diligence is expected. The letter also sets out exclusivity terms, meaning the duration and conditions of any exclusivity period. These are the first four of eight added items in Step 3 of the workflow.